**Conversations still on disk but no longer listed**

Earlier chats can drop out of the list while their data stays on the device. One trigger is a new organization, as when a user joins or leaves a team plan. Another is a deployment switching from a Claude account sign-in to a third-party platform, or the reverse, which leaves the add-in unable to reach them; moving to the Enterprise Admin Console is the exception. Claude for M365 treats such a connection mode change as an identity change. Excel, PowerPoint, and Word lose no data from it, while Outlook conversations may be deleted.